`evaluated_permission` holds the outcome of a tool call's permission check in Claude Managed Agents (beta). Its value is `"allow"`, `"ask"`, or `"deny"`, and it is recorded under any permission policy on three event types: `agent.tool_use`, `agent.mcp_tool_use`, and `agent.custom_tool_use`. Java and PHP spell the field `evaluatedPermission`, while C# and Go use `EvaluatedPermission`. Amazon Bedrock has one exception: there, an `agent.custom_tool_use` event includes the field only if one of the agent's custom tools sets a `permission_policy`.